A data engineer at a regional health plan has exported six months of claims for a fraud screen and wonders whether patient birth dates and coverage periods should be pulled out of those same claim files. In the fraud-detection skill of Anthropic's anthropics/healthcare repository, the answer is no. The skill's LOAD-CLAIMS.md guide, which Claude follows to map a payer's raw claims into a canonical six-table schema, says two tables carry the beneficiary side of the corpus: `members` and `enrollment`. Both come from the payer's member master / 834 enrollment feed, not from claims. `members` holds one row per person, and `enrollment` holds each person's coverage timeline. The engineer therefore needs a second input besides the claims export, namely the plan's member master or 834 enrollment feed, to fill those two tables.